**Q: We've got a dozen exciting AI ideas floating around the office, and honestly some are pretty flashy. How would someone like the IRC's tech lead pick between them?**

Kristy Crabtree of the International Rescue Committee (IRC) suggested that organizations look past "the immediately shiny thing." Speaking with Anthropic about the IRC's Claude dashboard pilot in Burkina Faso, she recommended thinking about the thing that is annoying and painful for staff to do. Her reasoning was that applying AI there allows staff to do more of the work they want to do. Crabtree is the IRC's Global Lead of Technology for Programs, and she gave this as advice for organizations figuring out where to start with AI.